A home-inspection software company reaches Claude through Microsoft Foundry. Inspectors wait on a blank page while long reports are written into a tool, and the developer assumes that faster delivery is either experimental or limited to Anthropic's own API.

Neither assumption holds. Fine-grained tool streaming, which sends a tool's input as Claude generates it, is stable on Microsoft Foundry and on all seven supported platforms:

- Claude API
- Amazon Bedrock
- Amazon Bedrock (bedrock-runtime)
- Claude Platform on AWS
- Claude Models on Google Cloud (Anthropic managed)
- Claude Models on Google Cloud (Google managed)
- Microsoft Foundry

To use it, the developer picks a supported model, enables streaming on the request, and sets `eager_input_streaming` to `true` on the report tool. The input is not validated before it streams, so the client must be ready for partial or invalid JSON.